**Who's who at Cove, and what each founder said about building on Claude**

Cove, maker of a visual workspace for collaborating with AI, was founded by veterans from Google Maps, Uber Eats and Stripe. Three co-founders are quoted in its customer case study on claude.com.

**Andy Szybalski, co-founder and design lead.** Szybalski spoke about the prompt, the instructions that Cove gives the large language model (LLM). "Our prompt is complex because there are many commands we want the LLM to access for manipulating the workspace—creating cards, editing text, adding columns to tables," he explained. Some parts must be very prescriptive about syntax while others require extreme creativity, and he called it crucial to find a model that excels at both.

**Mike Chu, co-founder and engineering lead.** Chu highlighted two key differentiators: Claude's large context window, which is how much material the model can consider at once, and prompt caching, which stores part of a prompt for reuse. "Claude's larger context window allows for nuanced steering of responses in a cost-effective way," he said. He added, "We cache about 70% of our prompt, mostly examples that drive good outcomes for our users."

**Stephen Chau, co-founder.** Chau spoke about where the product is headed: "We are excited to see models like Claude continue to advance their capabilities in reasoning and thinking. We hope Cove will be the user interface that complements these model advances so that people can get the most out of AI."